Capping each run of an already created recurring agent at $20 takes one Python call in Claude Managed Agents (beta). Express the amount in cents as the string `"2000"`, wrap it in a `limit` budget, and send it with the scheduled deployment's ID to `client.beta.deployments.update`:

```python
updated_deployment = client.beta.deployments.update(
    deployment.id,
    budget={"type": "limit", "max_list_cost": {"amount": "2000", "currency": "USD"}},
)
print(updated_deployment.budget.max_list_cost.amount)
```

The last line outputs `2000`, taken from the deployment object that the call returns.